**What exactly is OpenAlex? I saw it in the Claude marketplace and have never heard of it.**

OpenAlex, as its Claude marketplace listing describes it, is a free and open index of the world's scholarly research. The listing puts its coverage at more than 250 million works, a category that takes in journal articles, preprints, books and datasets. Alongside the works, the index holds the citations that connect one work to another and 100 million+ author profiles. Those profiles are linked to the institutions, journals, funders and topics behind the research. The marketplace entry is a connector that lets Claude search this index, and its tagline reads "Search 250M+ research papers, citations and authors".